**Double-clicking with a key held down**

To double left-click while holding keys such as "ctrl+shift", a browser action in the Claude platform's beta Messages API puts the chord in the optional `modifiers` field; "shift" and "cmd+alt" are other examples. The `target` is a `BetaBrowserClickTarget`, meaning a viewport coordinate or an element reference.

```json
{"target": {"type": "ref", "ref": "ref_7"}, "modifiers": "ctrl+shift"}
```

This example leaves out the optional `tab_id`, so it defaults to the active tab. The shape is `BetaBrowserDoubleClickInput`, the input of the `double_click` tool.